The pitch-deck skill in Anthropic's financial-services repository has four text density rules for investment banking slides. A content box holds at most 6-7 bullets, and each bullet point runs to no more than 2 lines. Parenthetical examples stay on the same line or are indented below it. Orphan words, meaning a single word left alone on a new line, are not allowed.